Imagine asking Claude to run a script that writes three files, then wanting to know what it produced. With `CodeExecutionTool20260521Param` in the Anthropic Go SDK, the answer is inside the `BashCodeExecutionToolResultBlock` of the response. Check the union's variant through `b.Content.Type` first. After that, the list to walk is `b.Content.Content`, which holds a `FileID` per written file, so three files yield three IDs.

```go
if b, ok := block.AsAny().(anthropic.BashCodeExecutionToolResultBlock); ok {
    if b.Content.Type == "bash_code_execution_result" {
        for _, output := range b.Content.Content {
            fmt.Println("file written:", output.FileID)
        }
    }
}
```